Getting a written description of a hosted picture from `claude-opus-5-6` needs only the picture's address and an instruction such as "Describe this image". With the Claude API TypeScript SDK, both go into a single user turn sent through `client.messages.create`. The address is wrapped in `source: { type: "url", url }` on a block of type `"image"`, which is the URL image source.

```typescript
await client.messages.create({
  model: "claude-opus-5-6",
  max_tokens: 16000,
  messages: [{
    role: "user",
    content: [
      { type: "image", source: { type: "url", url: "https://example.com/image.png" } },
      { type: "text", text: "Describe this image" },
    ],
  }],
});
```